# What depends on the model when you use async tools

Several rules for async tools in the Claude Messages API vary with the model that serves a request, so a loop that works on one model needs a second look before another takes over. Three terms recur: the wait tool (the `tools` entry that Claude calls to wait), a running result (a call is still in progress), and a late result (sent later for an earlier call).

**Server-side fallback.** Once a request includes any of the three, each model named in `fallbacks` must support async tools. A single one that doesn't makes the request return a 400 error. The default setting is more lenient:

```json
{ "fallbacks": "default" }
```

Here the API passes over fallback models without support. If no model is left for the refusal's category, the refusal stands.

**Client-side fallback.** Switching models in application code changes who chooses the model, not the requirement. The model that receives such a request must support async tools too.

**Stopping calls to a custom tool.** Where mid-conversation tool changes (beta) are available, keep the definition and send a `tool_removal` block. Existing calls go on accepting late results. A model without the feature needs a different approach: reply to further calls with a `failed` result that says the tool is no longer available.

**Adding the wait tool to a message thread.** Only a thread's first request, the create request, can send `tools`, and continue requests can't. A thread created without the wait tool must be replayed in a new create request that declares it. Because `tools` changes, some models require you to leave out `thinking` blocks.